A developer at a dental clinic chain wants Claude to operate an old Windows scheduling program that has no API, from a Node service. The beta computer toolset in the Claude TypeScript SDK fits. It connects the computer use tool to a driver, the developer's own class that operates the desktop. The driver subclasses `BetaAbstractComputerToolset20260801`, which comes from `@anthropic-ai/sdk/helpers/beta/toolsets` along with four supporting types. Its constructor takes toolset options, such as `confirm`, and forwards them to the base class with `super(options)`.

```typescript
import {
  BetaAbstractComputerToolset20260801,
  type BetaComputerCursorPositionResult,
  type BetaComputerToolsetOptions,
  type BetaScreenshotResult,
  type BetaToolsetCallContext
} from "@anthropic-ai/sdk/helpers/beta/toolsets";

class ClinicDesktop extends BetaAbstractComputerToolset20260801 {
  constructor(
    private display: Display,
    options: BetaComputerToolsetOptions = {}
  ) {
    super(options);
  }
}
```

`Display` stands for the developer's own wrapper around whatever controls the desktop, such as a VNC client. The class then needs one method for each tool it supports.